**Q: I've got nightly scripts that call Claude Code from the command line, plus a couple of Agent SDK projects. What do I have to bump so auto mode survives the February 2027 change?**

Update Claude Code everywhere you run this command, including CI machines:

```
claude -p
```

For the Agent SDK, the required version depends on the language. TypeScript projects need Agent SDK 0.3.345 or later, and Python projects need Agent SDK 0.2.192 or later. Anthropic listed these requirements in its December 18, 2026 deprecation notice, because auto mode will require server-side safety checks starting February 16, 2027 and client-side checks will stop working. Make the updates before that date.